The Sankey Diagram Maker plugin from Pagespool, listed in the Claude marketplace, includes two components. The first is Pagespool for D3, which connects to api.pagespool.com. The second is named sankey-diagram-maker. Both appear under "What's included" on the plugin's listing, which presents a tool for showing where something comes from and where it goes.